**Mocking up a checkout flow that looks like the real product**

Priya, a product manager, photographs whiteboard sketches of a new checkout sequence and pastes them into messages. The sketches look nothing like her company's app, and moving one button means redrawing a screen.

Claude Design suits this job. It lays out screens, flows, prototypes and visuals as artboards, and it does so in the user's own design system. The artboards can be edited by hand, so Priya can make a small change herself or ask Claude to make it.

She has three ways to begin. She can start from a conversation by describing the checkout screens she needs. She can start from her list of artifacts, which are the work products Claude makes and opens beside the chat. Or she can use Design in the sidebar, if she has it. On an Enterprise plan, an organization Owner chooses whether Claude Design is on.